**Building a tool list for one session in Python**

The session tool runner for Claude Managed Agents (beta) self-hosted sandboxes runs one session's tool calls and needs a `tools` list from you. Building it takes two steps in the Python SDK: open a context that knows the working directory, client and session ID, then turn that context into tools. Both pieces are imported from `anthropic.lib.tools.agent_toolset`.

```python
from anthropic.lib.tools.agent_toolset import (
    AgentToolContext,
    beta_agent_toolset_20260401,
)

# client: the SDK client; work: the claimed work item
async with AgentToolContext(
    workdir="/workspace", client=client, session_id=work.data.id
) as env:
    # skills downloaded to /workspace/skills/<name>/
    tools = beta_agent_toolset_20260401(env)
```

The context class is `AgentToolContext`, and the function that returns the list is `beta_agent_toolset_20260401`.